Irina mirrors each agent session's tool list and spending cap in an internal database. Her merge logic keeps producing duplicate tools, and it ignores cases where someone removed the cap.

Both bugs come from misreading the `session.updated` event of Managed Agents (beta, Claude API), emitted after an UpdateSession request changes something. `agent` is present only when the update changed the agent's tools or mcp_servers, and then it is the full materialised snapshot, not a diff, so she should replace her copy. `budget` is present only when the budget changed. It holds the new budget when one was set or replaced, and null when the update removed it.

In Python, with the event parsed from JSON:

```python
if event.get("agent") is not None:
    local["agent"] = event["agent"]    # full snapshot
if "budget" in event:
    local["budget"] = event["budget"]  # None means removed
```